**A conversation about taming a Claude Opus 4.6 build agent**

*Priya:* Our build-fixing agent runs on Claude Opus 4.6 now, and it reads half the repository before touching anything.

*Tomás:* That model explores more at the start than earlier ones did, especially with `effort` set high. The groundwork often improves the final result. The cost is unrequested context gathering, several lines of investigation at once, more thinking tokens and slower replies.

*Priya:* The system prompt still says "If in doubt, use the search tool."

*Tomás:* Delete it. Tools that older models called too rarely are likely to trigger appropriately on Opus 4.6, so that line causes overtriggering. Do you have any blanket defaults?

*Priya:* "Default to using the search tool."

*Tomás:* Make it conditional: "Use the search tool when it would enhance your understanding of the problem." If the model is still too aggressive after that, lower `effort` as a fallback.

*Priya:* It also keeps reopening decisions it already made.

*Tomás:* Tell it to choose an approach and commit, to reconsider only when new information directly contradicts its reasoning, and to course-correct later if the choice fails.

*Priya:* Can I set `effort` to keep each call under a fixed token count?

*Tomás:* No. Lower effort cuts thinking and token usage overall, but it promises no number. A strict limit comes from `max_tokens`.

*Priya:* Last thing: the build machine stalls when the agent runs commands.

*Tomás:* Claude's latest models fire off independent tool calls in parallel, bash commands included, and concurrent bash can bottleneck the system. Add this: "Execute operations sequentially with brief pauses between each step to ensure stability."